AGENTS.md in the "Ship Your First Managed Agent" workshop, which teaches Claude Managed Agents, sets a pacing rule for the coding agent: one part per request, then stop. Parts are done in order, and if an earlier part is still a stub, the agent does that one first and says so. Stubs for later parts must keep raising `NotImplementedError`, because the dashboard relies on them to show which parts are on. The single exception is an explicit request for all of it, such as "build everything".